Projects and Artifacts are Claude features that, combined with expanded context windows, make Claude an end-to-end solution for taking an initiative from idea to high-quality work output, according to Anthropic's Claude Enterprise announcement of September 10, 2024. Anthropic gave three examples. Marketers can turn market trends into a compelling campaign. Product managers can upload product specifications for Claude to build an interactive prototype. Engineers can connect codebases for help troubleshooting errors and identifying optimizations.